Five tools make up the toolset of a Claude marketplace plugin for querying a clinico-genomic research dataset, one that links exome sequencing with longitudinal health records. Three have names beginning with "get": `get_variant_frequency`, `get_dataset_overview` and `get_patient_count`. The remaining two are `check_gene_availability` and `search_concepts`. All five belong to the Helix GenoSphere plugin, which brings the Helix GenoSphere™ dataset into Claude.